A systems administrator keeps an inventory of the add-ons her colleagues use with Claude, and for each one she records the functions it exposes. A developer has asked to use a package-scanning add-on, so she needs to know how many entries to write down and what they are called.

The add-on is Socket, listed in the Claude marketplace as the Socket MCP server for scanning dependencies, where MCP means Model Context Protocol. Under the heading "Tools," its listing names exactly one item:

```
depscore
```

Her inventory entry is therefore short: plugin Socket, one listed tool, `depscore`. For the description field she can use what the listing says about the plugin as a whole, which is that it audits packages from npm, PyPI, Cargo and more, and that Claude returns security scores from 0–100 across five critical dimensions.